Up to one hour can pass between accepting Anthropic's Business Associate Agreement (BAA) in the Claude Console and the related controls applying to your organization. The change cannot be undone by an administrator, because the configuration stays on permanently after it is enabled. Both the delay and the permanence are properties of HIPAA readiness, the Claude API arrangement for organizations that process protected health information (PHI).